**Worked example: one product, several places to run it**

A company serves Claude inside an application and has Anthropic's approval to offer Enterprise Frontier Safeguards (EFS), which stores safety data in a bucket that the company or its customer holds. For customer traffic, EFS is a beta limited to select models.

The team starts with the promptability test: can end users send open-ended prompts and get open-ended output? In this application they can't, so the offering is non-promptable. The answer matters because it affects which customers must be eligible. The company also decides to hold the key and bucket itself.

On Claude Platform, this combination involves no eligibility check. The company uses one user profile for the whole application, a user profile being the API record that lets Anthropic tell the application's requests apart from others. The main EFS setup steps are written for Claude Platform, so they apply directly.

Moving the product to a cloud platform changes things. The team must ask its account team first about this path, and that includes Claude Platform on AWS. Setup instructions vary too:

| Platform | Steps to follow |
| --- | --- |
| Amazon Bedrock | "Offer Enterprise Frontier Safeguards on Amazon Bedrock" |
| Claude Platform on AWS | "Setup on other platforms" |
| Claude Models on Google Cloud (Anthropic managed) | "Setup on other platforms" |
| Claude Models on Google Cloud (Google managed) | Google Cloud setup steps for platforms |
| Any other platform where EFS can be offered | Contact the cloud provider's account team |